Anthropic's data use terms, found in the Commercial Terms of Service (https://www.anthropic.com/legal/commercial-terms) and the Data Processing Addendum (https://www.anthropic.com/legal/data-processing-addendum), apply to calls made to Claude through Microsoft Foundry. They are not the only terms in force, because Microsoft's terms also govern the use of Foundry. A customer who negotiated an agreement with Anthropic that covers Foundry consults that negotiated agreement in place of the two standard Anthropic documents.